The 20-value limit on project tag filters in the Usage and Cost Analytics API counts values in total across a request, and going over it returns a `400` error. Within the limit, values given for the same key combine with OR, and different keys combine with AND. This beta (`analytics-usage-cost-2026-08-24`) filter uses three of the 20 and matches `team` of `search` or `ads`, together with `cost_code` of `CC-4410`:

```json
{"claude_project": {"team": ["search", "ads"], "cost_code": ["CC-4410"]}}
```